A QA tester reading the record of a cloud-run Cowork session spots a blank piece of text inside a user's message and prepares to file a bug. The record came from Anthropic's Compliance API:

```
GET /v1/compliance/apps/sessions/remote/{claude_remote_session_id}/messages
```

The blank may be intended. This endpoint returns one remote session's transcript, where a remote session is a Cowork session running in an Anthropic-managed cloud environment. The transcript holds user prompts, assistant responses, and tool calls and results. Thinking blocks and images are not included.

Claude's apps add some notes for the assistant to a user's message without showing them to the user, and some of those notes are withheld. A withheld note appears as a `text` block returned empty with `added_as_context: true`. Other added text is returned in full. The tester checks the empty block for that flag; if it is there, the block is a withheld note.